**Q: One of my campaigns gets really cheap clicks, but I never set up conversion tracking on it. How would Claude's ad-manager skill grade it?**

It is told to withhold a grade. The ad-manager skill in Anthropic's Small Business plugin warns against judging a campaign that runs with no conversion event, because grading on clicks produces a confident verdict about nothing and moves budget wrongly. Its "good" example covers a sample campaign with USD 400 spent, 2,400 clicks and zero conversion tracking. The response gives no verdict, since nobody can say what the campaign produced, and notes that the cheapest clicks usually mean the cheapest attention. The first recommendation is to add a conversion event, then give the campaign 30 days.